Fatima maintains developer images for a logistics company. One folder of Claude Code plugins is shared company-wide, and each team keeps a second folder of its own. She has been merging the two into a single directory with a script so that one environment variable could point at it.

The merge step became unnecessary with Claude Code 2.1.79 (March 18, 2026), which changed `CLAUDE_CODE_PLUGIN_SEED_DIR` to support multiple seed directories. The paths are separated by the platform path delimiter, which is `:` on Unix and `;` on Windows.

On Unix machines:

```
CLAUDE_CODE_PLUGIN_SEED_DIR=/opt/company-plugins:/opt/team-plugins
```

On Windows machines:

```
CLAUDE_CODE_PLUGIN_SEED_DIR=C:\company-plugins;C:\team-plugins
```

An earlier release, 2.1.77 (March 17, 2026), had improved headless mode plugin installation so that it composes correctly with this variable.